**Questions and answers: IdP-managed auth for Claude connectors**

IdP-managed auth is the generally available identity source in Enterprise-managed auth, the Claude feature on Team and Enterprise plans that lets an admin authorize a connector for the whole organization. IdP stands for identity provider.

**What has to be in place first?**
Single sign-on (SSO) must be enabled on Claude and also on the connector. Once both have it, the identity provider signs the user into the connector.

**Where does a user's identity come from?**
It is inherited from the groups and roles that the user already holds in the identity provider.

**Is selecting IdP-managed in Claude enough?**
No. On the Connect step of the Managed authorization setup, the admin picks IdP-managed as the Identity source and confirms the identity provider connection. The setup guide then covers two tasks elsewhere: configuring Enterprise-managed auth for that connector in the identity provider, and enabling managed auth in the connector's own admin settings. Clicking "Run test" confirms that the connection works.

**Does Anthropic decide what data the connector can reach?**
It does not. Claude relays the authorization that the identity provider issues. The provider's policies and the connected service's permissions govern access decisions, scoping and reachable data. Third parties operate both the identity provider and each connector, under their own terms.

**What happens when an employee leaves?**
Deprovisioning them in the identity provider takes away their connector access at the same time. One caveat applies: a session that already exists ends only when the connector's access token expires or is revoked.